**Can one line of prompt really change whether Claude Fable 5.2 refactors repeated logic? Sounds too small to matter.**

The measured effect is large. In Anthropic's testing on small coding tasks, Claude Fable 5.2 consolidated duplicated code in about 75 percent of runs when the prompt contained this sentence, compared with under 10 percent without it:

```text
You are the owner and long-term maintainer of this codebase, and its design is up to you.
```

Once told that the code is its own, the model becomes much more likely to pull duplicates into one shared function. The sentence has side effects: Claude Fable 5.2 made changes nobody asked for, and in some runs it changed how an existing feature behaves. Review the diff, and skip the sentence where you want minimal changes.